**The `claude` field of a Claude Approvals verdict**

In the Claude Approvals policy file, `.claude/approvals.yml`, a rule's `verdict` map sets what Claude does and who has to approve a pull request. Its `claude` field takes three values. With `approves`, Claude can post an approving review once the **Claude Approvals** check passes, but only if every rule that applies says so and every changed file is covered. With `comments`, Claude withholds its approval. With `blocks`, the check fails, and the `seats` key, which counts required approvers, is omitted.

```yaml
verdict: { claude: approves, seats: 1 }
```